**Can I trial HIPAA readiness on one workspace and turn it off afterward?**

*I like to test settings before committing. On Claude Models on Google Cloud (Anthropic managed), is this a reversible per-workspace switch? And does it transfer if it's enabled on a different Anthropic organization?*

It is neither reversible nor limited to a workspace. HIPAA readiness covers your whole organization, and once you enable it the configuration is permanent. An administrator can't disable it.

It doesn't transfer either. HIPAA readiness on another Anthropic organization doesn't carry over to your organization on Claude Models on Google Cloud (Anthropic managed).

Do your evaluation before enabling. Review the feature eligibility table and "What HIPAA readiness does not cover." The HIPAA Implementation Guide at https://trust.anthropic.com/resources has the requirements, the covered features, and what to confirm with your Anthropic account representative.